**The status check prompt for Claude Tag**

A status check asks Claude Tag in Slack how far a task has come. Send it as a reply in the thread where the task is running:

```text
Status check — what's done and what's left?
```

Posted there, the question goes to the session that is doing the work, with full context. Location matters: the same question in a new thread makes Claude start a second session, which knows nothing about the first.